**Decision guide: proceed automatically or stop for you in Claude Code**

Claude Code has several settings that choose between automatic handling and leaving the step to you.

**Shell commands in plan mode.** `useAutoModeDuringPlan` lets the auto mode classifier review shell commands while the session is in plan mode. If you would rather be prompted, set it to `false`. The key goes in user, local or managed settings and not in the project file.

**A flagged request.** When a safety classifier flags a request, `switchModelsOnFlag` determines whether Claude Code switches models automatically or pauses. Any settings file can hold it.

**Starting workflows.** Two keys involve the name `ultracode`. The `ultracode` setting has Claude plan a workflow for each substantive task without being asked. `workflowKeywordTriggerEnabled` governs the typed word: it lets `ultracode` in a prompt start a workflow, and `false` makes the word safe to type without starting one. A third key, `workflowSizeGuideline`, sets how many agents Claude aims for in dynamic workflows. All three work in any settings file.

A developer who wants prompts in plan mode and no keyword-triggered workflows can put this in `~/.claude/settings.json`, the user file, which is in scope for both keys:

```json
{
  "useAutoModeDuringPlan": false,
  "workflowKeywordTriggerEnabled": false
}
```

Only the second line would be valid in the project file `.claude/settings.json`.

**Requests outside the main conversation.** Someone who delegates work to subagents can also set `subagentPromptCacheTtl`. It chooses the prompt cache lifetime for subagents and other requests outside the main conversation, and it accepts any settings file.